Halfway through a chat with a wedding-planning assistant, a couple signs in, and the developer wants their saved venue and budget notes plugged into the conversation already under way. Claude Managed Agents handles such notes with memory stores, a beta feature: workspace-scoped collections of text documents that persist across sessions.

The timing is the constraint. A memory store is attached by listing it in the session's `resources` array when the session is created, and only then. Adding a store to a running session is not supported, and neither is removing one. File resources differ here: the creation-only rule is specific to memory stores.

So the app has to know which couple it is serving before it creates the session. After a mid-chat sign-in, it creates a new session whose `resources` array includes that couple's store, identified by its `memstore_...` ID.